React Native and Flutter share one entry in "Forum-Derived Top Questions (Video SDK)", a reference in the Zoom plugin of Anthropic's knowledge-work-plugins repository. It lists four common Zoom Video SDK asks for these platforms: camera/mic permissions, native build issues, background/foreground behavior, and audio routing and device disconnects. Its answer pattern is to ask for the platform version and SDK wrapper version, along with minimal reproduction steps and logs.